Only devices and add-ons can go through the add-to-cart button route of the ACME Mobile demo in anthropics/commerce-agents. The demo offers a subscriber profile, `demo-user`, and a prospect profile, `demo-user-2`, and its memory runs in-process from the seed file `data/memory-seed.json`. The storefront chrome is served by `GET /api/account`. All of these are defined in `api/main.py`. The overview's `today_snapshot` and the `/base` read used by the portal come from a separate file, `api/merchant.py`.